Current literature from Wiley journals is the body of research that one Claude marketplace connector searches when producing answers. The results, as the connector's listing describes them, are answers backed by evidence and accompanied by complete metadata about their sources. The connector doing this search for Claude is named the Wiley Scholar Gateway Connector.